**Worked example: quoting EA-RFQ-2291 with questions still open**

Version 7 of the intake form contract in the claude-for-manufacturing plugin (repository anthropics/claude-plugins-official) defines what `customer-inquiry-intake` hands to `quote-build` in Chain 1, RFQ to quote. Its sample form belongs to a fictional customer, Example Aerospace, and has one quotable line, a machined aluminium bracket, that carries a real constraint violation. That violation is logged with the fields `constraint`, `requested`, `plant_capability` and `source`. Two other gaps go into separate registers:

```yaml
missing_register:
  - line_no: 1
    field: packaging
    why_it_matters: "Anodized parts ship with interleaving; unpriced if unstated."
    should_have_come_from: "customer terms page"

ambiguous_register:
  - line_no: 1
    field: required_delivery
    values_found:
      - { value: "2026-11-03", source_ref: "EA-RFQ-2291.pdf:p1" }
      - { value: "week of Nov 10", source_ref: "EA-RFQ-2291.pdf:p2" }
    why_it_matters: "A week's difference decides whether current shop load can absorb it."
```

Packaging is a commercial term, and it is null. For a null term, `quote-build` prices to the plant's own standard, names that assumption on the exclusions list, and leaves the missing-register row in place. A null `revision` on a line with a drawing is handled in a similar way: the quote is allowed only if its assumptions call the revision unknown and the row is kept. This line has revision `B`, so that rule does not apply.

The delivery date appears twice with different values. Where the quote depends on an ambiguous field, `quote-build` picks one value, says which, and states the other explicitly. Quantity breaks of 250 and 1000 were both captured; had breaks been requested and only one entry recorded, it would quote that entry and say the breaks were not captured.

Because `recommendation_provisional` is `true`, quoting waits on the estimator's instruction, and the quote records the outstanding answers as the assumptions behind the price.